**Choosing the memory file location for Claude's Memory MCP server**

To connect Claude to a persistent memory system over the Model Context Protocol (MCP) and specify where its `.jsonl` file is, add an entry that runs the Memory reference server with `npx` and passes the path as an environment variable. This entry goes under `mcpServers`:

```json
"memory": {
  "command": "npx",
  "args": ["-y", "@modelcontextprotocol/server-memory@2.2.2"],
  "env": {
    "MEMORY_FILE_PATH": "/path/to/memory.jsonl"
  }
}
```

The variable that carries the path is `MEMORY_FILE_PATH`. Always keep an exact version in `args`, check npm for the current one, and change it for security fixes. Dependencies remain unpinned.